Four chores sat on a robotics club's list before competition season: a steering bug, a tangled motor module, functions with no comments, and zero tests. The club's mentor wondered whether a Claude-based assistant would need a separate integration for each.

One feature serves all four: the text editor tool, supplied in a Messages API request under the name `str_replace_based_edit_tool`. Its typical uses match the list:

- Debugging: Claude finds and fixes bugs, from syntax errors to logic issues.
- Refactoring: targeted edits improve structure, readability and performance.
- Documentation: Claude adds docstrings, comments or README files.
- Test creation: Claude writes unit tests based on its analysis of the implementation.

The mentor keeps the same tool entry and changes only the prompt. The assistant's own code performs each file read and edit that Claude requests, since the tool is client-side.